The model x effort x thinking sweep is the stage of a measured Claude API latency search that tests combinations of model, effort level and thinking together on an eval. A larger model or a higher effort level counts as a paid lever, a latency change that can raise cost, yet its cost per task is known only after it has run. The sweep therefore includes such an option in its quick first pass and judges it on the cost measured in that pass.